**`id`, `display_name`, `current_value` and `desired_state`**

`id` identifies a control in the Claude Compliance API's security posture response; it is the same for every organization and never changes. `display_name` is the control's name in English. `current_value` is the value read for the control, and `desired_state` is the recommended value, or null when the organization has none. Both are display text whose wording can change. `current_value` is null on a manual control (one that only a person can check), while the status is `not_evaluated`, and while the status is `not_applicable` because the control applies only when another setting has a certain value.